Cost estimates for a refused-and-retried Claude request have to think in attempts rather than in whole requests, since each run on a model has its own billing and the response shows it. That is the billing model of server-side fallback (beta) on the Claude API, enabled by the `fallbacks` field. For estimates made ahead of time, token counting does not accept `fallbacks`, so a developer counts tokens separately with each model's ID.